**Designing chat history so thinking signatures stay valid**

*I'm fairly new to the Claude API and building a chat app with thinking turned on. During testing, a few sessions died with "The block is bound to a different conversation." How should I store history so future sessions don't hit this?*

Keep the conversation history append-only: add each new turn at the end and leave what you already sent as it was. That is how you stop new conversations from failing with this invalid thinking block signature error.

The 400 appears when a thinking block you send back fails the prefix check, and the things to compare are `system`, `tools`, and the messages before the block. Append-only history is prevention. A session that still has an edit in its history keeps failing when you resend that same history.